Your Anthropic account team is the contact for requesting access to self-hosted Claude Managed Agents and to the download of its release archive. Members of a Claude Console organization that already has access take a shorter route: sign in to the Claude Console and switch to that organization. After downloading, extract the archive. Its top directory is where every command of the Kubernetes install must be run, from a machine that has `helm`, `kubectl`, `docker buildx`, `openssl`, and the `ant` CLI.